**Avoiding lost events when watching a Managed Agents session**

Events can go missing if a program sends a task to a Claude Managed Agents session and only afterwards starts listening, because some may fire in the gap between the two calls. The fix is ordering: establish the server-sent event (SSE) connection, then send while it is open, which guarantees that the activity can be observed. In Python, that means placing the send call inside the `with` block of `client.beta.sessions.events.stream`.

```python
task = {"type": "user.message", "content": [{"type": "text", "text": "Run the tests."}]}

with client.beta.sessions.events.stream(session.id) as stream:
    # The connection is open at this point.
    client.beta.sessions.events.send(session_id=session.id, events=[task])
    # Read events from `stream` here.
```